**Three file frame fields to withhold from general-purpose logs (Inference hooks)**

`content`, `file_name`, and `actor` are parts of the file frame that Inference hooks (available only to Claude Enterprise organizations) sends for an upload covered by a file check, a beta feature. `content` holds the file or the reason it wasn't sent, `file_name` holds the name, and `actor` describes the user with fields such as `id` and `email_address`. Each of the three can contain personal data, so the AI security server that receives the frame should not write them to general-purpose logs.